The closing checklist at Aisha's bakery says "prep for tomorrow" and nothing more, so every shift interprets it differently. She needs each task spelled out enough for a newcomer to follow. Under the Detailed Steps heading of its standard operating procedure (SOP) template, the `/process-doc` skill in Anthropic's Operations plugin gives every step a name and four fields:

```markdown
#### Step 1: [Name]
- **Who**: [Role]
- **When**: [Trigger or timing]
- **How**: [Detailed instructions]
- **Output**: [What this step produces]
```

Who names the role that does the step. When gives its trigger or timing, such as the shop closing for the day. How holds the detailed instructions, and Output states what the step produces. Step 2 and later steps use the same format.